A sales director preparing for a client meeting dislikes briefing sheets where ticker, headquarters and market value sit in one long column on the left. She wants those facts spread across the page.

The tear-sheet skill of the S&P Global plugin (anthropics/financial-services) builds that layout with `createHeaderBanner(companyName, leftFields, rightFields)`. Under the name banner it places a single-row table at 100% width, split into two cells of 50% each, with `BorderStyle.NONE` borders and white fill. `leftFields` and `rightFields` are arrays of `{ label, value }` objects:

```javascript
const rightFields = [{ label: "Market Cap", value: "$124.7B" }];
```

Every object becomes one paragraph, with a bold run for the label and a regular run for the value, both at size 18 (9pt). Company identifiers go left and financial identifiers go right. The skill calls this two-column spread the most important visual signal of a professional tear sheet.